Adding a value to a project tag key from a shell takes a JSON body, a bearer credential (an organization-level Admin API key scoped `write:project_tags`) and the mandatory `anthropic-beta` header. The `anthropic-version` header may be left off, though it is shown here:

```bash
curl https://api.anthropic.com/v1/organizations/apps/project_tag_keys/$PROJECT_TAG_KEY_ID/values \
    -H 'Content-Type: application/json' \
    -H 'anthropic-version: 2026-10-21' \
    -H 'anthropic-beta: ce-project-tags-2026-10-09' \
    -H "Authorization: Bearer $ANTHROPIC_API_KEY" \
    -d '{"value": "x"}'
```

That curl request reaches the Claude Admin API's Add Project Tag Value endpoint, which eligible Claude Enterprise organizations can use in beta.